**Do I have to write my own server to message Claude Code from Telegram?**

No. Telegram already exists as a ready-made channel. In Claude Code, a channel is an MCP server that pushes events such as chat messages into your session, and the research preview of channels includes four existing ones: Telegram, Discord, iMessage and fakechat. You can use any of them instead of building a custom channel.

Writing your own server makes sense when the events come from something those four don't cover, for example webhooks from a CI pipeline or a monitoring system. Keep in mind that the whole feature is in research preview, and that Team and Enterprise organizations must explicitly enable channels first.